`import httpx2`, then `httpx2.alias_httpx()`, then `import httpx`: an application that aliases `httpx` for `anthropic` Python SDK 1.x opens its entry point with exactly this sequence. Once it has run, the name `httpx` refers to the `httpx2` module, the fork the SDK uses. The call raises `RuntimeError` when `httpx` or `httpcore` has already been imported. Calling it a second time is a no-op.

```python
import httpx2

httpx2.alias_httpx()

import httpx  # httpx.Client is httpx2.Client
```